A finished build whose outcome never reaches Claude can point to a loop that quit early. With async tools on the Messages API, a model such as `claude-opus-5-6` may tell the user something and call no tool while the build's call is still open. The application should keep the loop alive, wait for the build, and send its `tool_result` in a new `user` message. Loops that exit on `end_turn`, or that run `while stop_reason == "tool_use"`, skip this step.